Not every incoming demand letter calls for a new matter, a counter-demand, or a link to an existing matter. For a demand that needs none of these, the matter portfolio stays exactly as it was, and the demand remains in `~/.claude/plugins/config/claude-for-legal/litigation-legal/inbound/`. Anthropic's litigation-legal plugin, published in the claude-for-legal repository, calls this the standalone path of its `demand-received` triage skill, and it applies based on the recommendation and the user's confirmation.